**I assumed Claude Desktop needs root to set itself up on our servers over SSH. What does it install, and with what privileges?**

Root isn't needed. By default, Claude Desktop puts two programs in `~/.claude/remote/` on the remote machine: Claude Code and a helper program, which is named `server` on Linux and macOS. It does this separately for each user that it logs in as. Neither installing nor starting them takes `sudo`, and both run as that login user. For an administrator, the thing to review is what that account is allowed to do on the remote machine, including any `sudo` rules that apply to it.